**Our removal runbook for Claude Tag says to set `enabled = false` first. What's that for?**

We're deleting the Slack channel's resource anyway. It has no `enabled` line at all, and Claude is only on because of the workspace value.

**Answer:** The Claude Tag API (beta, Claude Enterprise organizations only) usually refuses to remove a channel while Claude is on there, and being on by inheritance counts. So the first `terraform apply` of a removal sets `enabled = false` in `settings`, along with `deletion_protection = false` on the `anthropic_beta_claude_tag_slack_channel` resource. The second apply, after you delete the resource block, removes the channel for good.

Your runbook should note one exception. With a restricted compliance configuration, removal works while Claude is on, so don't change `enabled`.